**We have a tutoring bot where each session runs to dozens of exchanges, and the history just keeps getting longer. Which Claude API caching mode would you start with?**

Start with automatic caching: a single `cache_control` field at the top level of each request. The API sets the cache breakpoint on the last cacheable block, and as you append the student's next message and resend, the breakpoint advances along with the conversation. Every request can then reuse the earlier exchanges as a cached prefix, and your code never tracks which block carries a marker.

That makes it the right default for multi-turn chat, provided your model and platform support it. Explicit block-level markers become the better tool in particular cases, such as a prompt ending in unique per-request content or one turn adding more than 20 positions.